**Q: I assumed `create_skill` was a function in the Anthropic Python SDK. I saw it in the Claude Cookbook's custom Skills notebook. What is it, and what comes back?**

It is a helper that the notebook "Building custom Skills for Claude" (October 15, 2025) defines for itself. It takes an `Anthropic` client, the path of a skill folder as a string, and a display name, then uploads the folder:

```python
result = create_skill(client, str(modeling_skill_path), "Financial Modeling Suite")
if result["success"]:
    modeling_skill_id = result["skill_id"]
    print(result["latest_version_id"])
else:
    print(result["error"])
```

Check `success` first. A successful upload gives you `skill_id` and `latest_version_id`, while a failed one gives you `error`. Keep the `skill_id`, because later message requests use it to reference the custom skill.